**Confirming domain and certificate with real traffic**

Domain and certificate correctness isn't established by a Claude Enterprise MCP tunnel's connection log lines, so a real request is needed as soon as the MCP server has a connector. Recruit someone from your organization. They open their connector settings in claude.ai, locate the connector, and sign in by clicking **Connect**. Then they prompt Claude to call any one of its tools. This procedure is the tool call test, and its result is read afterward in the `mcp-proxy` log. For a research preview tunnel, release 3.0.0 or newer is required.